**Q: I administer Claude Code for a team. The sandbox has an escape hatch, and I'd like to shut it off by policy. Which setting does that?**

Look at `allowUnsandboxedCommands`. Claude Code 2.0.30, released on October 30, 2025, added this sandbox setting so that the `dangerouslyDisableSandbox` escape hatch can be disabled at policy level. The two names are easy to confuse: `dangerouslyDisableSandbox` is the escape hatch itself, and `allowUnsandboxedCommands` is the setting used to disable it. The sandbox mode was new at that point, since version 2.0.24 (October 20, 2025) had released it for the BashTool on Linux and Mac only ten days earlier.